**`CLAUDE_CODE_PROVIDER_MANAGED_BY_HOST`**

`CLAUDE_CODE_PROVIDER_MANAGED_BY_HOST` is a variable that a host platform sets for Claude Code. When it is set, usage metrics default to on for Google Cloud's Agent Platform, Amazon Bedrock, Microsoft Foundry and Claude Platform on AWS, where they are normally off. The standard opt-out still works:

```bash
export DISABLE_TELEMETRY=1
```

The change is limited to metrics. Error reporting and `/feedback` reports remain off by default on those four providers.